**Which model IDs can power a Managed Agents agent?**

*I remember agents being an Opus-only thing. Can I pick a Haiku or Sonnet model for Claude Managed Agents?*

You can. Claude Managed Agents, which is in beta, supports twenty models across five families:

- Fable: `claude-fable-5-2`, `claude-fable-5-1`, `claude-fable-5`
- Mythos: `claude-mythos-5-2`, `claude-mythos-5-1`, `claude-mythos-5`, `claude-mythos-preview`
- Opus: `claude-opus-5-6`, `claude-opus-5-5`, `claude-opus-5`, `claude-opus-4-8`, `claude-opus-4-7`, `claude-opus-4-6`, `claude-opus-4-5-20251101`
- Sonnet: `claude-sonnet-5-6`, `claude-sonnet-5-5`, `claude-sonnet-5`, `claude-sonnet-4-6`
- Haiku: `claude-haiku-5-5`, `claude-haiku-4-5-20251001`

Copy the IDs exactly. Two of them carry a date suffix, `claude-haiku-4-5-20251001` and `claude-opus-4-5-20251101`, while the other eighteen have none.